"The inputs are fine but the grading is vibes" describes an eval that is only partly trusted, and for a Claude-powered app the response is to retain those inputs and build the grading again. An eval that earns no trust drops to being one of several places to draw inputs from. Reusing the grading and starting from the eval as it stands requires confidence from both the owner and an audit. These outcomes form the trust-based reuse decision in `/claude-api build-eval`.